# On-call handoff: short-lived gateway tokens on our self-hosted Claude Managed Agents server

You are inheriting a self-hosted Claude Managed Agents server that runs with `inference.provider: gateway` and `inference.credentials.supplier: oauth_exchange`. It authenticates to our model gateway with tokens that expire.

**How a token is obtained.** The server first calls an HTTP callback, set in the required `inference.credentials.assertion.url`, and receives a signed assertion. A second step can trade that assertion for a token at an OAuth token endpoint. We configure that step under `inference.credentials.exchange`, but the whole group is optional. If someone deletes it, the gateway gets the callback's return value directly.

**Files that must exist.** We authenticate to the callback with `mtls`, which requires both `cert_file` and `key_file` under `inference.credentials.assertion.auth`. A move to `bearer_file` would require `token_file` there instead. At the token endpoint we use `client_secret_post`, which, like `client_secret_basic`, requires `inference.credentials.exchange.auth.secret_file`. All of these settings hold paths.

**The number to watch.** `inference.credentials.renew_before` is at its default of `90s`. The server abandons a cached token that long before expiry and gets a fresh one for the next model call. It also rejects every token that is valid for less than that duration. If the identity team proposes shorter tokens, confirm that the setting stays below the new lifetime.

**What the callback sees.** `inference.credentials.assertion.forward_metadata` has no default, and we use it to pass one session metadata key. The value shows up in the callback's request body as `session.metadata`. The API caller wrote that value, so our callback looks it up in our own records before acting on it. Keep that lookup in place when you change the callback.